Tomás maintains a Python inventory agent for a bookshop, and his team likes declaring data shapes with types. He is adding a stock-lookup function that Claude can call, where the title is always given but the branch can be skipped. He wants a typed declaration in which some keys may be absent.

For a custom tool in the Python Claude Agent SDK, a TypedDict class gives a typed input schema with optional keys. The simple dict schema for the `@tool` decorator, such as `{"latitude": float}`, can't do this, because it requires every key. The other route to an optional parameter is the JSON Schema form, with the parameter left out of `required` and read through `args.get()`.

Whichever form Tomás picks, he declares the parameter optional in the schema and applies its default in the handler, the async function that runs when Claude calls the tool.